Two of the eight features that Anthropic listed on the way to `v1.0` of the Claude Code GitHub Action appear with a line through them. One concerns letting Claude see the CI results of GitHub Actions, and the other concerns letting bot users trigger @claude. The remaining six entries are written without strikethrough. All eight sit under the heading "Path to 1.0" in the beta-era roadmap, ROADMAP.md, in the anthropics/claude-code-action repository.